The `design-handoff` skill in the design plugin of Anthropic's GitHub repository anthropics/knowledge-work-plugins opens its list of principles with "Don't assume" and "Use tokens, not values". It explains the first this way: "If it's not specified, the developer will guess. Specify everything." For the second, it gives an example: a handoff spec should reference the design token `spacing-md`, not the value `16px`.